Enterprise Frontier Safeguards (EFS) works with ten version 5 Claude models when a company offers it to customers in beta. By family, the model IDs are:

- Fable: `claude-fable-5`, `claude-fable-5-1`, `claude-fable-5-2`
- Opus: `claude-opus-5`, `claude-opus-5-5`, `claude-opus-5-6`
- Sonnet: `claude-sonnet-5`, `claude-sonnet-5-5`, `claude-sonnet-5-6`
- Haiku: `claude-haiku-5-5`

Eligible customers can use these models while their safety data sits in a bucket that the company or the customer holds.